**Q: Minimum arguments for the Claude Tag Slack workspace resource in Terraform?**

Two arguments are required on `anthropic_beta_claude_tag_slack_workspace` in the Anthropic Terraform provider. `id` is a String holding the workspace's identifier, which starts with `slws_`. `settings` is an Attributes block holding the workspace's own settings.

```terraform
resource "anthropic_beta_claude_tag_slack_workspace" "example_beta_claude_tag_slack_workspace" {
  id = "slws_01Hq8TzW5mKc2YbX7vNd4RfJ"
  settings = {
    enabled = true
  }
}
```

Be careful about what `settings` omits. Terraform clears any setting that you leave out, so the workspace inherits it. In the configuration above, stored values such as `instructions` or `model` would be cleared on apply, including the first apply, and a cleared setting cannot be restored.